**I contributed from a fork. Shouldn't Code Review's result count toward the Claude Approvals check like it does for everyone else?**

Not yet. On a fork's pull request, Claude Approvals counts no classifier's answer until a maintainer, meaning someone with write access, vouches for a commit. That includes Code Review, as well as any custom classifier the repository's policy uses.

Outside observe mode (the mode in which the check ends neutral), a maintainer vouches by reading the change and then commenting `@claude approvals rerun` followed by the latest commit's full SHA, with nothing else in the comment. Classifiers can then run for that commit. A rerun comment from a GitHub App's bot account starts an evaluation but doesn't vouch for a fork's commit, so a person with write access has to do it.